**Glossary of Anthropic SDK middleware terms**

**Middleware (interceptor).** A hook in the Anthropic SDK that runs a developer's code around the HTTP exchange with Claude: once before the HTTP client sends a request and once after the response arrives. Both names refer to the same thing. It is the feature to use for intercepting or modifying SDK traffic.

**Cross-cutting concern.** A job that applies to many calls instead of one. Logging, custom retries, request annotation and resending a declined request to a fallback model are typical uses of middleware.

**Next handler.** One of the parameters that a middleware function receives, alongside the outgoing request. It is the middleware that follows in the chain. The last middleware has nothing after it, so its next handler sends the request with the HTTP client.

**Chain.** The sequence of registered middleware. With middleware A followed by middleware B, a request moves from the SDK to A, then to B, then to the HTTP client. The response retraces those steps backward: B sees it first, then A, then the SDK.

**Way out and way back.** The two halves of a middleware function, separated by its call to the next handler. Statements placed ahead of that call can inspect or replace the request. Statements placed behind it can inspect or replace the response.

**Attempt.** One try at sending a request. The SDK retries automatically, and each retry is a new attempt that passes through every middleware again. A middleware that logs or measures time therefore records once for each attempt, not once for each API call. The calling code gets its result after the last attempt.